**Is there a quick Claude walkthrough for writing marketing copy that sounds like our brand?**

Yes. Claude Academy has a use case called "Create on-brand content". It is a marketing workflow that runs in Claude Cowork and is listed at about 10 minutes. It covers four kinds of copy, all written in your company's brand voice: blog posts, landing page copy, emails and ad copy.

The steps are to optionally add the Marketing plugin, connect your tools, put the campaign brief, brand guidelines and a few strong past pieces in a working folder, and then give Claude one prompt that requests the whole content set. Later steps turn the result into a customized skill, a scheduled task and something your teammates can share.